Rolling Claude out in Word to a whole organization, or to chosen users or groups, is done at admin.microsoft.com, the Microsoft 365 Admin Center. An admin first enables "Let users access the Office Store", found under Settings, Org Settings, User owned apps and services; without it, users may not see the add-in. The admin then searches for "Claude for Microsoft 365" in Microsoft AppSource from Settings, Integrated apps, Add-ins, and assigns it. A role activated through Microsoft Entra Privileged Identity Management cannot complete this Claude for Word deployment.